**Why the session calls kubectl and sbatch itself**

Platform teams already have conventions for how GPU jobs are run, and a job-submission tool written elsewhere would have to adapt to them. The authors of Binder Gauntlet, the miniprotein binder design plugin in anthropics/life-sciences, argue that a Claude Code session issuing `kubectl` and `sbatch` commands directly, under the rules on their cluster README, makes that adaptation more quickly than any tool of theirs. For this reason they chose on purpose to include no wrapper script with Route B, their route for running GPU steps as batch jobs on a cluster.